"Help me debug this Claude API call" and "help me sort this list" get different treatment. The first asks for debugging with the Claude API, so Anthropic's reference material loads on its own; the second is general programming and loads nothing. Requests to build or optimize with an Anthropic SDK or Claude Managed Agents (beta) fall on the loading side, whereas ML and data-science work does not. What switches on is the `claude-api` Agent Skill.